**`HTTPS_PROXY`, `HTTP_PROXY` and `NO_PROXY` for an MCP tunnel**

Of these three environment variables, `HTTPS_PROXY` is the one that a Claude Enterprise MCP tunnel stack uses when your network has a forward proxy. It carries the forward proxy's address to the setup component and the tunnel client, and the address begins with `http://`. Leave `HTTP_PROXY` unset. `NO_PROXY` is unnecessary, since the forward proxy handles only connections to Anthropic. Where the forward proxy demands credentials, a rule that admits the stack without them is the preferred arrangement.